# Checklist: moving a stateless Python chat service onto message threads

A stateless chat service uploads the whole conversation on every Messages API call. Message threads (beta, header `message-threads-2026-08-12`) keep the conversation on the server for a short time, so that later requests carry only new messages. These steps port such a service to the Python SDK's thread helper, which is preferred over writing the `thread` field yourself.

1. **Check the package.** The helper needs `anthropic` 2.2.0 or later. Earlier releases lack it, and also lack the `thread` request parameter and the tool runner's `thread` option.
2. **Move the per-conversation settings into the constructor.** Building the helper makes no API call.
3. **Put the system prompt and tools there too.** In a thread, `system` and `tools`, with any `cache_control` on them, belong to the create request alone. The helper omits them from continue requests.
4. **Replace each call with `thread.send(...)`.** The first send creates the thread, and later sends continue it.
5. **Drop any code that sets the threads beta header.** The helper adds it.
6. **Keep your storage.** The helper holds the full conversation in memory only. If a chat has to survive the process, go on saving your own copy.

```python
import anthropic

client = anthropic.Anthropic()

thread = client.beta.messages.thread(
    model="claude-opus-5-6",
    max_tokens=16000,
    cache_control={"type": "ephemeral"},  # optional
    system="You help gardeners plan vegetable beds.",
)

thread.send({"role": "user", "content": "I have a small shaded plot."})
reply = thread.send({"role": "user", "content": "What could I plant there?"})

for block in reply.content:
    if block.type == "text":
        print(block.text)
```

The `cache_control` line can be removed. When present, it caches each turn. The reply is an ordinary message, so existing code that walks its `content` blocks needs no change.